Whether a participant is muted, has video on, or holds the host or manager role can be read from the participant object in the Zoom Video SDK for Windows. Mute state comes from `getAudioStatus()` and video on/off state from `getVideoStatus()`. Roles are checked with `isHost()` and `isManager()`, and identity with `getUserID()` and `getUserName()`, the latter giving the display name. The Windows API reference in the Zoom plugin of Anthropic's knowledge-work-plugins repository names this object `IZoomVideoSDKUser`, which is supplied by callbacks or by `session->getMyself()`.

```
getUserID()      → const zchar_t*
isManager()      → bool
getVideoStatus() → ZoomVideoSDKVideoStatus
getAudioStatus() → ZoomVideoSDKAudioStatus
```